The Logfire plugin, made by Pydantic and offered in the Claude marketplace, adds Logfire observability to Python applications through auto-instrumentation. Four Python libraries are named in its listing as covered by that auto-instrumentation: FastAPI, httpx, asyncpg and SQLAlchemy. The listing follows those names with "and more", so the four are examples from a longer set rather than the full list.